**Q: What exactly triggers Access Transparency? Same on every platform?**

Access Transparency, the record of Anthropic personnel access to covered data, turns on one workspace at a time, and the triggers vary with where you use Claude.

On Claude Platform or Claude Models on Google Cloud (Anthropic managed), any of three actions on a workspace does it: turning on Enterprise Frontier Safeguards (EFS, in beta), attaching a customer-managed key, or turning off Anthropic Human Review.

On Claude Platform on AWS, there are two triggers: turning on EFS for the workspace or attaching a customer-managed key to it.

You can't turn it off afterward. If you offer EFS to your customers, the organization carrying their traffic follows different rules.